**Postmortem: reports marked finished while the agent was still revising**

*Background.* Our reporting service runs on Claude Managed Agents (beta). Each job defines an outcome, a goal for the agent to work toward, and the service follows the session's span events. Spans are observability markers placed around activity for timing and usage tracking. The full set is `span.model_request_start`, `span.model_request_end`, `span.outcome_evaluation_start`, `span.outcome_evaluation_ongoing` and `span.outcome_evaluation_end`.

*What went wrong.* The service closed a job at the first `span.outcome_evaluation_end`. That event completes one evaluation cycle, and a result of `needs_revision` means that another cycle is coming. Jobs closed early therefore published drafts.

*Side effect.* Token totals were low as well. We add up the `model_usage` field of each `span.model_request_end`, which holds the token counts for the inference call that just completed. Once a job was closed we stopped reading, so calls made during later cycles were never counted.

*Fix.* The Python service now closes a job only for a terminal result:

```python
TERMINAL = {"satisfied", "max_iterations_reached", "failed", "interrupted"}

def evaluation_is_over(result: str) -> bool:
    return result in TERMINAL  # "needs_revision" means another cycle follows
```

*Follow-ups.*

1. Show "evaluating" from `span.outcome_evaluation_start` onward, and refresh that indicator on each `span.outcome_evaluation_ongoing`, which is a heartbeat sent during the evaluation.
2. Publish automatically only on `satisfied`, and send the other three terminal results to a person.
3. Pair `span.model_request_start` with its end event to time each call.